An in-tier figure and an out-of-tier figure from side-by-side table columns can both appear in extracted text without it being clear which is which. Line-by-line interleaving causes this: pieces of neighboring cells alternate, sometimes with a cell's text dropped mid-sentence into the next column. The values themselves usually make it through. Anthropic's Claude for Healthcare plugin documents this risk for any table with multiple value columns, option A vs option B included, as the table caveat of its doc-extract skill.